A maintainer of an open-source project wonders how hard it would be to connect an AI model to her tool, and whether years of public docs and community posts would count for anything. Grafana Labs, an open-source company, built Grafana Assistant on Claude Sonnet 3.7 and Claude Haiku 3, and its experience speaks to both questions. Maurice Rochau, Senior Product Manager at Grafana Labs, said, "Integration with Claude is easy due to the available docs and best practices." Anthropic's Grafana case study added that Grafana's extensive public documentation, community contributions and openly available code help Claude understand the Grafana ecosystem deeply. According to the case study, this ease allowed Grafana to move quickly from concept to working prototype.